Frankfurt and Freiburg both appear on the Claude marketplace listing for AnythingMCP, the plugin that connects Claude to business APIs. Frankfurt is the EU hosting location, and Freiburg, Germany, is where the product was built. The listing calls AnythingMCP GDPR-ready, in its own words, and offers a choice of deployment: users can take the cloud service or run it themselves under the AGPL license.